**Q: With Chat and Cowork unified on, I believe Claude's Analytics API still separates a skill's chat use from its Cowork use. Can you confirm?**

Confirmed. In the Claude organization Analytics API, `AnalyticsSkillChatCoworkUnifiedMetrics` records a skill's use in Chat and Cowork unified on one day, in two parts. The `chat` key holds the skill's use in chat conversations, and the `sessions` key holds its use in Cowork sessions.

The API also defines a related object for each kind of use recorded while members had Chat and Cowork unified turned on: `AnalyticsSkillChatCoworkUnifiedChatMetrics` for chat conversations and `AnalyticsSkillChatCoworkUnifiedSessionsMetrics` for Cowork sessions.